Evaluate is a feature of the Anthropic Console that Anthropic announced on July 9, 2024. It lets developers test a prompt against a range of real-world inputs directly in the Console, rather than managing tests manually across spreadsheets or code. According to Anthropic, testing of this kind can help a developer build confidence in a prompt's quality before deploying it to production.